By default, reading Claude Tag's Slack workspaces through the Anthropic Terraform provider fetches every item, and an explicit limit of 0 does the same. Capping the result at a given number requires setting a limit on the `anthropic_beta_claude_tag_slack_workspaces` data source. That optional numeric argument is `max_items`. The example below removes any cap, since zero is treated as "fetch all".

```hcl
data "anthropic_beta_claude_tag_slack_workspaces" "everything" {
  max_items = 0
}
```